**An edit on the host that new sessions don't see**

Ingrid updates the team's coding conventions in `~/.claude/CLAUDE.md` on a running server, then starts three fresh sessions. All three still follow the old conventions.

Her server is a runner for a Claude Code self-hosted environment (public beta on Team and Enterprise plans), the process that executes cloud sessions on her company's infrastructure. The runner gives each session its own config directory, seeded from a snapshot of the host's `~/.claude/`. It captures that snapshot once, at startup. The `settings.json`, `CLAUDE.md`, hooks, agents, commands and skills in the runner image become every session's user-level baseline, which makes this the right place for shared conventions.

Starting a new session doesn't refresh the snapshot. A config change on a running host takes effect only after the runner restarts, so Ingrid restarts it and then opens another session.